**What audience does Claude Tag's token carry for my authorization server?**

*I'm setting up validation on our auth server and need to know which audience value to expect. I figured I could just edit it later if I get it wrong.*

You can't edit it later: in Claude Tag federated agent access, the token audience is fixed once the authorization server is connected. Its value depends on what you enter when connecting. If you fill in the server's issuer identifier, the audience is that identifier as you typed it. The issuer identifier must be an HTTPS URL on the same host as the token endpoint and must follow the same address rules. If you leave the issuer identifier empty, the audience is exactly the token endpoint URL. Decide which one your server expects before you connect.